**Our repos range from small internal scripts to the service the whole business runs on. I understand Code Review lets us set a different depth for each one. Correct?**

Correct. In Claude Code's Code Review, generally available since October 15, 2026, admins pick one of three review levels for each repository: Quick, Standard or Deep. Standard is the default. The intent is that routine codebases get a quick pass while the most critical ones get a deep review, so your scripts could be set to Quick and your core service to Deep. Anthropic says that every level delivers high-quality reviews.